The principal investigator of a multi-site medication study enrolls women who could become pregnant, and she must write down what happens if one does: who is told and what changes for that participant.

Section 8.3.9 of the clinical protocol template in the clinical-trial-protocol skill (Anthropic's anthropics/healthcare repository) lists what to cover when it applies. She states the study's pregnancy-related policy and procedure. She includes appropriate mechanisms for reporting to the Data Coordinating Center (DCC) or the National Institutes of Health (NIH), the Investigational New Drug (IND) or Investigational Device Exemption (IDE) sponsor, study leadership, the Institutional Review Board (IRB) and regulatory agencies. She also provides appropriate modifications to study procedures. The template's examples are discontinuing the study intervention while continuing safety follow-up, and requesting permission to follow pregnant women to pregnancy outcome. The template notes that pregnancy is not itself an adverse event.